**Q: A user approves our kiosk app for Zoom, so I assume it needs a callback address for Zoom to send them back to, like a web app does?**

It does not, provided the kiosk uses Device Flow. The callback address is the redirect URI, and the Zoom plugin's OAuth flows guide in Anthropic's knowledge-work-plugins repository marks it as required in only one of Zoom's four OAuth flows: User OAuth, where the user authorizes in a browser.

Server-to-Server (S2S) OAuth, Device Flow and the Chatbot flow are all listed as not needing a redirect URI. In Device Flow the user enters a short code on a separate device, and the kiosk obtains its tokens by polling `https://zoom.us/oauth/token`. S2S OAuth and Chatbot involve no user interaction in the first place.